At a marketing agency, Aisha supports analysts and copywriters who all use Claude inside Office. The analysts need different connected tools and skills from the copywriters, and she wonders how the add-in can be given settings that differ from one person to the next.

The answer in the Claude for Microsoft 365 Install plugin is this command:

```
/bootstrap
```

It builds the bootstrap endpoint for the Claude Office add-in. According to the plugin's marketplace listing, that endpoint covers per-user MCP servers, skills and dynamic config, which matches the three things Aisha is thinking about: connected servers, skills and changing settings. She runs `/bootstrap` from the plugin to build the endpoint as part of her deployment. The plugin as a whole provisions direct cloud access for the add-in through Vertex AI, Bedrock, Azure AI Foundry, or an LLM gateway.